In a draft system prompt for a ski resort's snow-report agent, a developer has typed three paragraphs explaining where the saved slope notes live and what they cover. Every time the notes are reorganized, those paragraphs go stale.

With memory stores, the beta Claude Managed Agents feature for persistent text documents, the platform supplies this orientation. The `description` given at creation is passed to the agent and tells it what the store contains. When the store is attached to a session and mounted as a directory, a note describing each mount is added to the system prompt automatically, so the agent knows where to look. (On Amazon Bedrock the agent uses service-run memory tools instead of a mounted directory.) The developer's effort belongs in a clear description, shown here in Python:

```python
store = client.beta.memory_stores.create(
    name="Slope Notes",
    description="Lift names, trail difficulty labels, and report wording.",
)
```